Running a support chatbot for an app's users looks quite different from reselling API access to developers through a gateway. On the Claude API, though, both put you in the same position: other people, your customers, are using Claude by way of something you operate. Those app users and those developers are end customers, and both setups are standard examples of when user profiles are the feature to use.